**I'm new to this and a bit daunted. Did the teams Anthropic writes about overhaul their whole way of working with Claude Cowork all at once?**

They did not. Anthropic's guide "Deploying Claude across your organization" says of the teams it covers that they "didn't transform how they work in a single step. They each took one, then kept going." The change was incremental in each case: one step first, with further steps after it. The guide also describes the sequence that adoption followed across very different companies and teams at Anthropic. It began with connecting Claude to real work and getting one deliverable back, and moved on to encoding what worked as a skill, then bundling and sharing it.